A substitute teacher covering a fourth-grade class knows the lesson is about comparing fractions but has no idea what official code that topic carries. She still wants a short check that matches the standard.

She does not need the code. When the Learning Commons Knowledge Graph connector is available, the k12-check-for-understanding skill (anthropics/k12-teacher-skills) has Claude infer the code from the topic and then look up the standard:

```
find_standard_statement(code="<code>", academicSubject="Mathematics")
```

If that call returns nothing, the skill has Claude retry with `keywords=[...]`, filled with the distinctive content words of the topic. This lookup comes first in the skill's Knowledge Graph sequence, because the later calls take the `caseIdentifierUUID` of the resolved standard.